A data-analysis notebook lets people keep typing while Claude Sonnet 5.5 runs queries. The developer needs to decide where a mid-task correction like "use last quarter only" goes in the next Claude API request, and appending it to the query output looks easiest.

That is the one spot to avoid. Claude Sonnet 5.5 is trained to resist malicious instructions arriving through tool results, and user text inside a `tool_result` block is the placement it most often misreads as such an injection. Never put user words there.

Deliver the input as a user turn. The user message that carries the `tool_result` blocks gets one more content block, so its order is:

1. All `tool_result` blocks, holding only tool output.
2. A text block after the last `tool_result`, holding the user's words, here "use last quarter only."